Before generated SQL can run against a database, the query has to be separated from the rest of Claude's reply. Two string splits do it in Python when the prompt has asked Claude to wrap the query in tags:

```python
result = generate_sql(prompt)  # sends the prompt to the Claude API, returns the reply text
sql = result.split("<sql>")[1].split("</sql>")[0].strip()
print(sql)
```

Index `[1]` selects what follows the opening tag, and index `[0]` selects what precedes the closing one. The Claude Cookbook's Text to SQL guide, dated September 23, 2024, uses `<sql>` and `</sql>` as the tag pair for this extraction.